Mei maintains an internal reporting bot and wants to print Claude's questions neatly for analysts. She had planned to store replies by position, as answer 0 and answer 1.

With the Claude Agent SDK for TypeScript, a handler for `AskUserQuestion` (the tool through which Claude asks clarifying questions) keys answers by question text. It loops over `input.questions`. Each entry has `header`, `question`, `options` and `multiSelect`, and each option has a `label` and a `description`.

```typescript
const answers: Record<string, string> = {};

for (const q of input.questions) {
  console.log(`\n${q.header}: ${q.question}`);
  q.options.forEach((opt: any, i: number) => {
    console.log(`  ${i + 1}. ${opt.label} - ${opt.description}`);
  });
  const response = (await prompt("Your choice: ")).trim();
  answers[q.question] = parseResponse(response, q.options);
}
```

`prompt` and `parseResponse` are Mei's own helpers: one reads a terminal line, and the other turns it into option labels or free text. She checks `q.multiSelect` to tell analysts whether several choices are allowed.